On his laptop, a pub-quiz host runs a Python script that has Claude draft trivia rounds. He wants GitHub Actions to run it on every push and needs to know the order of the pieces.

With Workload Identity Federation (WIF), the job authenticates to the Claude API by exchanging a GitHub identity token for a short-lived Anthropic access token. The workflow grants `id-token: write` (GitHub issues the token only to jobs that request it) and `contents: read`, lists the federation variables under `env`, checks out the code, writes the token to a file and runs the script:

```yaml
name: Call Claude
on: push

permissions:
  id-token: write
  contents: read

jobs:
  call-claude:
    runs-on: ubuntu-latest
    env:
      ANTHROPIC_FEDERATION_RULE_ID: fdrl_...
      ANTHROPIC_ORGANIZATION_ID: 00000000-0000-0000-0000-000000000000
      ANTHROPIC_SERVICE_ACCOUNT_ID: svac_...
      ANTHROPIC_WORKSPACE_ID: wrkspc_...
      ANTHROPIC_IDENTITY_TOKEN_FILE: /tmp/gha-jwt
    steps:
      - uses: actions/checkout@v5
      - name: Fetch GitHub OIDC token
        run: |
          curl -sS -H "Authorization: Bearer $ACTIONS_ID_TOKEN_REQUEST_TOKEN" \
            "$ACTIONS_ID_TOKEN_REQUEST_URL&audience=https://api.anthropic.com" \
            | jq -r .value > "$ANTHROPIC_IDENTITY_TOKEN_FILE"
      - name: Run your script
        run: |
          pip install anthropic
          python your_script.py
```

`ANTHROPIC_WORKSPACE_ID` is required when the federation rule covers multiple workspaces.